**Our repo has a `deploy` skill at the top level and another `deploy` skill inside `apps/web/.claude/skills/`. How do I call the inner one in Claude Code?**

Type `/apps/web:deploy`. When a skill in a nested `.claude/skills/` directory has a directory name that clashes with another skill, Claude Code builds its command from two parts. First comes the subdirectory path relative to the working directory, here `apps/web`. After a colon comes the skill directory name, here `deploy`.

```
apps/web/.claude/skills/deploy/SKILL.md  →  /apps/web:deploy
```

The slash inside `apps/web` stays a slash. This path-prefixed form is the rule for the clash case, where the nested skill's directory name matches another skill's.